A stakeholder who asks about "weekly active users" needs that phrase resolved to one specific, governed entity in the data model. Anthropic's analytics agent does this by consulting reference surfaces that guide it through the warehouse. The semantic layer ranks highest in trust, roughly followed by lineage and the transformation graph, then the query corpus, then business context. In "How Anthropic enables self-service data analytics with Claude," published June 3, 2026, Anthropic's data team groups these four under the name sources of truth.